**New to this. My client's message to an MCP server came back with code -32700. What did I break?**

The JSON text itself. Under version 2026-07-28 of the Model Context Protocol (MCP) specification, -32700 is `ParseError`, the JSON-RPC error a server returns when it receives invalid JSON and cannot parse the message. The error object can look like this:

```json
{
  "code": -32700,
  "message": "Parse error: Invalid JSON"
}
```

Check the exact text your client sent and run it through a JSON parser. Had the JSON been parseable but lacked a required request field such as `jsonrpc` or `method`, the server would have answered with `InvalidRequestError` (-32600) instead.